**Create Service Account and List Service Accounts (Claude API)**

Create Service Account and List Service Accounts are Claude API Organization endpoints on the service accounts path, called with `POST` and `GET` respectively:

```
POST /v1/organizations/service_accounts
GET  /v1/organizations/service_accounts
```

Both require an OAuth access token with the `org:admin` scope. The token comes from `ant auth login --scope org:admin` or from a workload identity federation rule. Admin API keys are not accepted.